**Claude Code common workflows**

The common workflows for Claude Code are short recipes for everyday development, and there are six of them. Prompt recipes handle routine tasks such as exploring code, fixing bugs, refactoring, testing, pull requests and documentation. Resuming a previous conversation lets one task span multiple sittings. Parallel sessions with worktrees keep concurrent edits from colliding. Planning before editing lets you review the approach before Claude starts the work. Delegating research to subagents keeps your main context clean. Piping Claude into scripts serves CI and batch processing.